With `Anthropic::AWSClient`, a Ruby application calls Claude Platform on AWS. Support is available in beta and is part of the main `anthropic` gem, the Anthropic Ruby SDK, though the `aws-sdk-core` gem must also be installed. The client learns its workspace either from a `workspace_id:` argument passed to the constructor or from the `ANTHROPIC_AWS_WORKSPACE_ID` environment variable.

```ruby
# workspace_id holds your workspace ID
client = Anthropic::AWSClient.new(workspace_id: workspace_id)
```